**Claude's bash tool did `export BUILD_MODE=release` in one call. Can a later call count on that variable?**

Yes, provided your application reuses the same bash process. The bash tool on the Claude API is designed around one long-lived shell that your application keeps alive across tool calls. Since every command runs inside that process, the working directory, environment variables and any files a command creates are still there for the next command.

```json
{"command": "export BUILD_MODE=release"}
```

```json
{"command": "echo $BUILD_MODE"}
```

The second call sees what the first one set. The persistence comes from your process rather than from the API, which is stateless. A session restart discards the variable, because the replacement shell starts clean.